The audit checklist in Anthropic's eval-audit-and-sweep skill states that "no answer" is not the same as "negative answer". Claude is to check whether the harness and grader separate a model asserting a negative, such as "no matching records found", from a model failing to produce an answer through an empty response, a crash, a truncated stream or unparseable output. If both get the same label, a model that errors on every input can score identically to one that correctly found nothing. The checklist says to look for this especially in detection, classification and retrieval evals where "none" is a valid answer.